# Enterprise Admin Console data terms and essential telemetry

From Claude Desktop 20.3155.0, an app configured by the Enterprise Admin Console holds essential telemetry (crash, error, and performance reports) on the device until a user signs in and Anthropic supplies the organization's data terms. It deletes the reports unsent under any of these terms:

* HIPAA-ready status
* Zero data retention, or non-default retention for data Anthropic stores (console retention periods for on-device chats, tasks, and Code sessions don't count)
* Organization-managed encryption keys, or approval to add them
* Data storage outside the US

A failed start before the terms are first read is still reported.